The design-playground template, used by the playground skill of the Playground plugin in anthropics/claude-plugins-official, assigns specific controls to layout and responsiveness in its interactive HTML pages. Layout structure is chosen through clickable cards, for example sidebar-left / top-nav / no-nav. Responsive behavior is explored with a viewport-width slider, which lets the user watch a grid reflow at breakpoints.